**Tool search on Microsoft Foundry deployments hosted on Azure**

Microsoft Foundry deployments hosted on Azure don't support tool search, the Claude Agent SDK feature that loads tool definitions on demand. These deployments reject it server-side. The SDK detects the rejection and loads tool definitions upfront for that deployment instead. The `ENABLE_TOOL_SEARCH` environment variable, which normally controls the feature, can't override the fallback, since the deployment itself is what refuses tool search.